An entry of `context_management.edits` with `"type": "compact_20260112"` configures threshold compaction, the beta Claude Messages API feature (header `compact-2026-01-12`) that summarizes older context once input reaches a set size. The `type` string is required. Three optional fields sit beside it: `trigger`, an object, decides when compaction fires; `instructions`, a string, decides how the summary is written; and `pause_after_compaction`, a boolean, decides whether the API stops after summarizing.

```json
{
  "type": "compact_20260112",
  "trigger": {"type": "input_tokens", "value": 100000},
  "instructions": "Focus on preserving code snippets, variable names, and technical decisions.",
  "pause_after_compaction": true
}
```